A message's Transcript is what to look for when a platform offering Enterprise Frontier Safeguards (EFS) on Claude Platform gets a 404 error while reading that message. The next action depends on who holds the bucket. A platform that holds the bucket searches it for the Transcript. If the bucket is held by the customer, the review is the customer's to do.